Marta keeps a hand-edited list of which Model Context Protocol (MCP) servers at her genomics lab let her pipeline client check on slow jobs. The list goes stale whenever a server changes.

In the tasks design of MCP proposal SEP-1686 (created 2025-10-20), a client discovers support by trying it:

1. Optimistically add task metadata to the request, which is called task augmentation.
2. Call `tasks/get`, the status query, and handle any resulting errors to detect missing support.
3. Fall back to handling the direct response.

No complex handshake or feature-detection protocol is involved. The proposal recommends waiting for the `notifications/tasks/created` notification before polling, and treats proactive polling as a fallback for constrained environments only.

SEP-1686 is a historical record of the experimental feature in the `2025-11-25` specification, so Marta should confirm the behavior against the current specification.